Hobbyists editing smart-home scripts chat with an assistant on Claude Fable 5.2. It often begins calling tools without a word, and people who step away return to a last message they can't interpret alone. Since a human is directly in the loop, the developer can add this to the system prompt, for new conversations only:

```text
Before you start, say in a line what you're about to do; brief updates while you work help the user follow along. Close with a short recap that stands on its own (what you found, what you did, and what's next), so a reader who only sees the last message has the full picture.
```

In every run of Anthropic's coding tasks with this text, Claude Fable 5.2 wrote a message ahead of its first tool call. The cost was roughly 20 percent more output tokens per task.